Back in early 2025, a weather briefing service for sailors gave Claude a tool for fetching marine forecasts. Its developer wanted every briefing to open with the same fixed words, and she had been pasting them onto the front of the reply afterward, which sometimes made the first sentence read awkwardly. She assumed that writing the start of Claude's answer herself was off limits once tools were in the request.

The technique she wanted is called prefill: the developer supplies the beginning of Claude's response, and Claude continues from it. On January 15, 2025, the Claude API began allowing developers to prefill Claude's response when using tools. From that release, a request like hers could include the forecast tool and the prefilled opening words together, so Claude wrote the rest of the briefing to follow on from them.